**Submitting, viewing and removing Message Batches**

To send several Message creation requests to Claude as one batch, a developer calls `POST /v1/messages/batches`. To see every batch in a Workspace, ordered with the newest creation at the top, the call is `GET /v1/messages/batches`. Removing a batch takes its identifier in the path, as `DELETE /v1/messages/batches/{message_batch_id}`. All three operations belong to the Claude Message Batches API.